**Q: Setting up a cost dashboard for Claude Models on Google Cloud (Anthropic managed). I'd prefer some read-only viewer role over an admin one. Is there a lighter predefined option?**

Not among the predefined roles. `roles/claude.admin` is the only predefined role that grants the permissions for the usage and cost analytics endpoints (beta) and for the legacy usage report, `GET /v1/organizations/usage_report/messages`. The analytics permissions are `usageAnalytics.list` for `GET /v1/organizations/analytics/usage` and `costAnalytics.list` for `GET /v1/organizations/analytics/cost`. The dashboard must authenticate with Google Cloud credentials, because Admin API keys don't work on this platform, and it must send its requests to the organization-level base URL. Dollar figures have to come from the analytics cost endpoint, as the platform has no legacy cost report.